DeepMind, GitHub and BeReal return zero funding rounds in S&P Global data, because they sit under Alphabet, Microsoft and Voodoo respectively and capital events for divisions and wholly-owned subsidiaries are tracked at the parent level. Companies like these can be spotted through warning flags in `references/sector-seeds.md` or through the `status` value `"Operating Subsidiary"` returned by `get_info_from_identifiers`. Leaving them out of funding queries is Rule 2 of funding-digest, a skill of the S&P Global plugin in anthropics/financial-services.